A cloud architect, Hiro, is preparing an internal FAQ about the company's Claude rollout. His draft says that because the app identifies devices only by a random value, its usage numbers can't be tied back to the company. He wants to confirm the sentence before publishing.

The sentence needs correcting. Claude Desktop on third-party (3P) does generate a random device identifier with no name or email address, but the app sends it to Anthropic with an organization ID while essential or non-essential telemetry is on. In addition, on Claude Platform on AWS and on Claude Models on Google Cloud (Anthropic managed), Anthropic can link usage metrics to the organization's workspace.

Hiro's company deploys the app on Claude Platform on AWS, so his FAQ should say that Anthropic can link usage metrics to the company's workspace.